**The Anthropic Contact and Sales team: cancelling a sales-assisted Enterprise plan**

An organization's Anthropic Contact and the Anthropic Sales team are the two parties to approach about cancelling a sales-assisted Claude Enterprise plan. Reaching out to either one opens the cancellation discussion, and the Sales team is available at https://claude.com/contact-sales. Self-serve Enterprise plans work differently, since an Owner or Primary Owner cancels those from Organization settings > Billing.